**Decision guide: should your application use the advisor tool?**

The Claude API advisor tool (beta, header `advisor-tool-2026-03-01`) lets a lower-cost executor model ask a higher-intelligence advisor model for a plan or course correction mid-generation. Three questions show whether it suits your workload.

**What shape does the work have?** The strongest candidates are long-running agentic jobs, including coding agents, computer use and multistep research pipelines, where most turns are mechanical and the plan matters greatly. There you get near advisor-solo quality while most tokens are generated at executor rates. Three shapes are a weaker fit:

- Single-turn Q&A offers nothing to plan.
- A pure pass-through model picker already lets users choose their own tradeoff between cost and quality.
- Some workloads genuinely need the advisor model's full capability on every turn.

**Which model do you run today?**

| Current setup | Advisor to add | What to expect |
| --- | --- | --- |
| Sonnet on complex tasks | Opus | Total cost stays similar or falls |
| Sonnet on complex tasks | Claude Fable 5.2 | The quality lift is maximized |
| Haiku, wanting more intelligence | Opus or Fable | Cost exceeds Haiku alone but stays below switching the executor to a larger model |

**How far apart are the two models?** The benefit shrinks as the executor's own capability approaches the advisor's, so an executor that is already nearly as capable as its advisor gains less.

Results depend on the task. Treat the table as a starting point, and evaluate the pairing on your own workload before adopting it.